**Updating an untrusted file in a live session without losing reasoning**

*Our long Claude API sessions have a shared `AGENTS.md` in the opening message. I want updates to arrive as tool results, yet keep Claude's earlier thinking. Possible?*

Yes, with a tradeoff. Keep the opening message and `system` exactly as last sent, and append each new version as a `tool_use` / `tool_result` pair. Thinking produced since those two last changed stays valid. The cost is that the old text remains where it is read as an instruction.

If either changed earlier in the conversation, also set `prefix_mismatch_behavior` under `thinking.block_binding` to `"drop_block"`, which drops mismatched blocks so requests succeed. That setting needs `adaptive` thinking.

This approach doesn't suit text holding a secret, injected instructions or personal data you must delete. Such text has to be removed.